Sam, a hobbyist building a budgeting assistant, wants Claude to hand arithmetic off to code. He has written the Python function, yet he is unsure how to describe it so the model knows its name and what input to send.

The Claude Cookbook "Tool evaluation" notebook (Python, published September 10, 2025) contains a minimal tool definition he can study:

```python
calculator_tool = {
    "name": "calculator",
    "description": "",
    "input_schema": {
        "type": "object",
        "properties": {
            "expression": {
                "type": "string",
                "description": "",
            }
        },
        "required": ["expression"],
    },
}
```

The definition has three top-level keys: `name`, `description` and `input_schema`. The schema is an object with a single property, `expression`, typed as a string and listed under `required`. Both `description` values are empty, and the notebook's comments label them unhelpful, so Sam should borrow the structure and write real descriptions for his own tool.